**Reporting on one team out of four**

Lucas directs four product teams at a fintech company on Claude Enterprise, and an Owner has let him run Claude usage reports on all four groups. Today he wants to look at the design team only.

Lucas is a smart reports delegate, a non-admin who can run smart reports on an assigned scope. In **Analytics**, he sees only **Smart Reports**. His list is titled **Your reports** and contains only the reports he ran.

When he clicks "New report," the **People in scope** menu offers just the groups, departments, or cost centers assigned to him, in this case his four groups. All of them are selected to start, so he narrows the selection down to the design group. The menu has no whole-organization option for a delegate.